# Worked example: reading the output of a `claude -p` job

A scheduled job runs Claude Code in non-interactive mode with `-p`, and its log contains three messages. Placeholders stand in for the variable parts of the first two.

```text
Managed settings contain invalid entries, including PreToolUse/PermissionRequest hooks that are NOT loaded; fix or remove each entry:
  <source> (<field>): <message>
otelHeadersHelper failed (OpenTelemetry export headers unavailable): <error>
MCP server 'internal-api': headersHelper not run — this workspace has no persisted trust; accept the trust dialog here once interactively, or set projects["/Users/you/project"].hasTrustDialogAccepted in /Users/you/.claude.json.
```

**First message.** This stderr block says that organization-deployed managed settings hold a hook entry Claude Code can't load, so that hook doesn't run. The indented line gives the managed source, the field if any, and the problem, for instance an unknown hook `type` or a hook placed outside the `hooks` key. If a line lists a `hooks` field as ignored, every hook from that source is inactive. Its administrator fixes or removes the entries, except that a `parent managed settings` line goes to the developer of the launching application. Before v2.1.300, this case appeared under `Managed settings failed to load; policies from the failed source are NOT in effect:`.

**Second message.** The `otelHeadersHelper` script for OpenTelemetry export headers failed. With `-p`, the failure goes to stderr in this wording instead of appearing as a terminal notification.

**Third message.** Claude Code connected `internal-api` with only its static `headers`. It skipped the `headersHelper` because that is a shell command and the folder lacks saved trust. The line is written once per server and only in non-interactive mode.